**An array, an encoded array, or plain lines**

Suppose a Workflow tool call asks for two subagents, one to list flaky tests and one to check fixtures. In Anthropic's orchestration mode example (Claude API, Python SDK, `claude-opus-5-6`), that `subtasks` value is accepted as a real array, as an array serialized into one JSON string, or as newline-separated text. All three produce the same clean list of prompts, with blank entries and non-string items dropped and an empty list for non-list input. The helper responsible is `normalize_subtasks`.

```python
# Each call returns ["list flaky tests", "check fixtures"]
normalize_subtasks(["list flaky tests", " check fixtures "])
normalize_subtasks('["list flaky tests", "check fixtures"]')
normalize_subtasks("list flaky tests\ncheck fixtures")
```